A locksmith trade association's member chatbot shows a polite paragraph saying that Claude won't help with a question. The logs record no attempt on the second model, and the developer files it as a bug.

Claude Platform has more than one kind of decline. A classifier refusal comes from a safety check, and the Messages API marks it with `stop_reason` set to `refusal` and details in `stop_details`. That kind is what fallback, the resending of a request to another model, responds to. An answer that declines in ordinary text is a different kind and doesn't trigger fallback.

To tell them apart, the developer inspects `stop_reason` on the logged response. If it isn't `refusal` and the decline sits in the text content, the missing retry is expected behavior.